**What happens to unlisted profile items under srt on Windows**

Only two files lying directly in the profile directory, `.npmrc` and `.gitconfig`, escape exclusion when Anthropic Sandbox Runtime (srt) grants sandboxed commands read access to a Windows user profile (alpha). An unnamed directory receives no grant, though it receives no deny either. Packaged applications' data is protected at `%LOCALAPPDATA%\Packages`, and the library shields its own state at `%LOCALAPPDATA%\sandbox-runtime`. Anyone looking for the library's CA key will find it outside the profile altogether, in `%ProgramData%\sandbox-runtime`.